# Review Comments: A Draft Summary of MCP Veto Powers

A teammate drafted a summary of who can overrule whom in the Model Context Protocol (MCP) project. The comments below check it against SEP-932, the Specification Enhancement Proposal created on 2025-07-08 that defined MCP's governance roles.

> **Draft:** "A Maintainer's decision about an SDK is final."

Please revise. Maintainers are responsible for specific components such as SDKs or documentation, have write/admin access to their repositories, and may establish component-specific processes. Their decisions can still be vetoed by the Core Maintainers, the same group that appoints them.

> **Draft:** "Any one Core Maintainer can block a Maintainer."

SEP-932 is more specific: the Core Maintainers veto Maintainer decisions by majority vote. The summary should add that they meet bi-weekly for decisions, that they are responsible for protocol evolution and project direction, and that the role requires a deep understanding of the MCP specification.

> **Draft:** "Core Maintainers are the top level."

One level sits above them. Lead Maintainers can veto any decision, they appoint and remove Core Maintainers, and they have admin access to all infrastructure.

> **Draft:** "The leads are two Core Maintainers picked each year."

SEP-932 describes no yearly selection, so that phrase should go. It named two Lead Maintainers, Justin Spahr-Summers and David Soria Parra. Give the 2025-07-08 date alongside the names, because the proposal is preserved as a historical record and does not reflect changes made after it was finalized.